# True or false: five claims about mid-conversation system messages

Each claim concerns mid-conversation system messages, the Claude feature that adds a system instruction partway through a conversation. The Messages API takes it as a `role: "system"` entry in `messages`, and Managed Agents takes it as a `system.message` event.

**"Microsoft Foundry has one model list."** False. Hosted on Azure, Foundry supports the feature on six models through the Messages API. Hosted on Anthropic, it supports 13.

**"Claude Haiku 5.5 works on both Foundry hosting options."** True. It is one of six models, with Claude Opus 5.5, Claude Opus 5, Claude Opus 4.8, Claude Sonnet 5.6 and Claude Sonnet 5.5, that support the feature through the Messages API on Foundry hosted on Anthropic or on Azure. The same six are supported on Amazon Bedrock (bedrock-runtime, InvokeModel only), Claude Platform on AWS and Claude Models on Google Cloud (Google managed).

**"On Claude Platform on AWS, Managed Agents covers fewer models than the Messages API."** False. Both cover the same ten: Claude Fable 5.2, Claude Fable 5.1, Claude Fable 5, Claude Opus 5.6, Claude Opus 5.5, Claude Opus 5, Claude Opus 4.8, Claude Sonnet 5.6, Claude Sonnet 5.5 and Claude Haiku 5.5.

**"Zero data retention applies without conditions."** False. The feature is eligible for zero data retention (ZDR), but restrictions apply to Covered Models.

**"The feature is HIPAA eligible."** True. Its HIPAA status is eligible, alongside the conditional ZDR status.